**I'm comparing hosting options for an agent product and want per-user credential storage wherever we land. Where can I get Claude Managed Agents, and is it further along on one platform than on another?**

Three platforms offer it: the Claude API, Claude Platform on AWS, and Claude Models on Google Cloud (Anthropic managed). The status is identical across them. Managed Agents is a beta on each one, with availability listed for all models. The credential storage you're describing is the vaults feature, where a vault holds one end user's credentials for third-party services. Vaults are part of the Managed Agents API, are in beta on every model, and require the beta header `managed-agents-2026-04-01`.